Writing a verifier from scratch is one way to test that no Access Transparency event was removed or altered after being committed to the transparency log (beta, read through the Compliance API). Anthropic's own tooling is the other. Verification is optional, because Anthropic maintains the log whether or not anyone checks it. A developer who wants the ready-made route can take the open-source verifier kept in the GitHub repository https://github.com/anthropics/axt-verify, which is named `axt-verify`. The release in use must be able to rebuild the newest leaf version that the log writes.